**Keeping form elicitation working after URL mode**

An MCP implementation that already uses form elicitation, which gathers information through in-band requests, keeps working with one addition: the `mode` parameter on `elicitation/create`. A client is not obliged to adopt URL mode, which directs users to a browser URL, right away; it MAY start with form mode alone. Servers, for their part, SHOULD look at a client's declared capabilities before sending a request for a specific mode. These rules form the migration path of the Model Context Protocol proposal SEP-1036, created 2025-07-22. It has Final status, and later protocol changes are not shown in it.